A loading spinner that looks stuck is the symptom that Claude Academy pairs with streaming tool calls as the remedy. Anyone building with tools on the Messages API who wants to avoid frozen spinners can open the course "Tool use with the Messages API" and go to the lesson called "Streaming tool calls: No more frozen spinners".